A rule that forces every refactor into single-file changes may once have helped an earlier Claude model stay on track, but it would block a newer one from the coordinated cross-file edits it can handle well. Anthropic uses this example in "How Claude Code works in large codebases" to show that instructions tuned to today's model can work against a future one, turning either redundant or restrictive after a new release. The instructions at risk are those in CLAUDE.md, the context file that Claude Code reads automatically each session.